A student new to Claude Code asks it to create a like button for his class project and wants to know what happens between sending the prompt and getting a reply, and what is left for him to do.

The Claude Code team calls this cycle the "agentic loop." Every prompt starts a manual loop in which the user directs each turn. Claude gathers context, takes action, checks its work, repeats if needed, and responds. For the like button, Claude reads his code, makes the edit, runs the tests, and hands back something it believes works.

The remaining steps are his. He manually checks the result, for instance by trying the button himself, and then writes the next prompt, which starts the agentic loop again.